A bike shop's Java assistant diagnoses problems first. Only after the mechanic agrees with the diagnosis should Claude gain a parts-ordering tool and fresh instructions about pricing. Today the developer restarts the conversation at that point.

On models that support mid-conversation system messages and tool changes, a running loop in the Claude SDK's tool runner (beta) can make both changes.

For instructions, take over the message history, meaning your code manages the messages for that turn, and append a system message after the turn's tool results.

For tools, call the runner's helpers:

- Java: `addTool()`, `removeTool()`
- TypeScript and PHP: `addTools()`, `removeTools()`
- C# and Go: `AddTools()`, `RemoveTools()`
- Otherwise: `add_tools()`, `remove_tools()`

Adding and removing both require a runner created with the `inline-tools-2026-09-15` beta, on a platform that accepts that beta.